The `audience` matcher on an Anthropic Workload Identity Federation rule makes Anthropic reject JWT-SVIDs (signed SPIFFE tokens) issued for other relying parties. A rule that omits it accepts tokens for any audience, including those a workload requested for unrelated services. Always set it, and give spiffe-helper or the Workload API call the identical value.

```json
"match": {
  "subject_prefix": "spiffe://prod.example.com/ns/inference/sa/worker",
  "audience": "https://api.anthropic.com"
}
```